**Turning a session event log into messages and tool cards**

A chat interface for an agent has to convert a log of events into messages and tool cards, and it needs a list of threads. One Anthropic example for Claude Managed Agents, which is in beta, handles the conversion with a single reducer and fills its thread list with sessions (running instances of the agent). The agent in this app acts as a spreadsheet analyst. It is the assistant-ui quickstart, assembled from assistant-ui primitives and published at `managed-agents/assistant-ui` in `anthropics/claude-quickstarts` on GitHub.